A designer who usually lays out airy marketing brochures is asked to format a lengthy stock research report and leaves wide margins and several text-only pages. The quality checklist in the initiating-coverage skill, in the equity-research plugin of Anthropic's anthropics/financial-services repository, asks for the opposite in an initiation report. It calls for a dense layout with 60-80% page coverage and minimal white space. Every page should have both text and visuals, meaning charts or tables, so his text-only pages each need one added. Fonts stay consistent throughout, with Calibri, Arial or similar named as options. Headers and footers with page numbers are required, and the document should be built on a professional business report template.